Tomás inherited an agent loop that someone built a while ago around an earlier Claude model. It caps iterations, spawns helpers, trims context and slips reminders into the conversation. He suspects some of this scaffolding is out of date but doesn't want to review every file by hand.

Claude Code 2.1.335 added a command for this review:

```
/claude-api harness-audit
```

The harness is the code that surrounds and drives an agent. The audit looks for harness code written for older models in five areas: loop limits, sub-agents, context management, injected reminders and session-start code. It then proposes fixes as a diff. Because the output is a proposed diff, Tomás can read each suggested change against his code and decide which ones to take.